**MCP and web tools in openshell-policy**

MCP tools and web tools bypass the NVIDIA OpenShell sandbox, so the openshell-policy reference (anthropics/claude-quickstarts) does not govern them. Claude Managed Agents dials MCP servers itself, and web search and web fetch run on Anthropic's side. The design's response is to refuse admission: a session whose resolved agent has either kind of tool gets no worker, unless the session's profile accepts them by setting `outside_routes`.